**Why the Sentry credential is replaced, not updated**

Replacement is the path that the Sentry triage quickstart in Anthropic's claude-quickstarts repository takes when its Sentry credential needs re-authorizing, and an in-place update is not used. The cause lies in how Claude Managed Agents defines an `mcp_oauth` vault credential. Three of its fields are fixed after creation: `mcp_server_url`, `token_endpoint` and `client_id`.